The Microsoft Learn MCP Server, offered through the Microsoft Learn plugin in the Claude marketplace, supports three kinds of action on Microsoft's official documentation. A client can search through the documentation, it can fetch a complete article, and it can search through code samples. The clients named in its listing are GitHub Copilot and other AI agents.